A first-shift supervisor would like yesterday's production numbers ready when she walks in, but nobody is awake overnight to approve anything, and she does not want an unattended job altering plant records.

The Claude for Manufacturing plugin links its skills into five chains, and one suits her: Morning plant pulse, a scheduled chain that runs `data-consolidate` and then `daily-production-report`. It is the only one of the five with no approval gates anywhere in it.

The plugin's README explains why this is safe to run unattended overnight: the chain writes to no system of record. Its dashboard, the Operations Command Center, lives in her own Claude artifact store. It is published per site on the first run, updated on each later run, and private until she shares it.